**Q: Sixty agents in a Claude Managed Agents workflow run means sixty results landing on my main agent for it to sort through, right?**

That's not where they go. In a workflow run (beta), every agent returns its result to the workflow program, the code that the session's agent wrote to run and coordinate those agents. The agent that the session runs is not the recipient.

Because the program holds the results, it advances without that agent's help: it determines which agents run next and writes the prompt for each of them. The session's agent normally gets a turn to read what the run did after the run ends, though that turn can come later or not at all.